How long a chat, file, or project stays available depends on the retention rules an organization has configured, with indefinite retention as the default, unless a user deletes the item first. Those rules apply to content. The event records describing activity, such as a chat being created or a file being uploaded, are on a separate 6-year schedule that the content policy doesn't control. That separate schedule belongs to the Activity Feed of Anthropic's Compliance API.